`stream`, `speed`, `fallbacks` and `max_tokens: 0` are four settings that a request in the Claude Message Batches API can't carry. That API processes Messages API requests asynchronously, and the restriction covers each request placed in a batch. It holds even where the Anthropic Java SDK builder has a method for the setting, so the presence of a method does not mean a batch request may use it.